**Why users in regulated industries and the EU shaped a model choice**

Users in regulated industries and the EU need their data safeguarded, and for that reason one AI coding assistant holds candidate language models to strict criteria on protecting customer data. When the company settled on Claude, the point that decided the matter was Claude's security posture, as Anthropic's case study tells it. The company was Tabnine.